An online physics course lets students ask Claude to simulate a pendulum or a projectile. To run the programs Claude writes, the course's developer keeps a pool of isolated containers alive, and patching and cleaning them now takes more of her week than building lessons does.

Code execution, a server-side tool on the Claude API, is built for when Claude needs to run code in a sandbox that the developer doesn't want to manage. The sandbox is an Anthropic-hosted container with file and bash sub-tools built in, so Claude can work with files and shell commands inside it. There is no client-side execution, and the container pool can be retired. She declares the tool in `tools`, and Claude handles the rest.

The separate bash tool would not solve her problem, because it is client-side and her own code would still execute the commands.